Kenji sells to large hospital networks, while his colleague Ana covers dozens of small clinics. When Ana tries the Claude account-research workflow that Kenji built, it assumes his customers and his order of steps. John Albert, a business development rep at Anthropic, covers this problem in his August 7, 2026 article about his team's use of Claude. He advises making shared Claude skills, the workflows a team sets up in Claude, general enough to adapt to the whole team's way of working. His reason is that segments, books of accounts and workflows differ across reps. Anthropic's business development team therefore keeps its shared skills general enough to adapt rather than scoped to one person's routine. Before sharing again, Kenji would remove what fits only his own routine.